Code that talks to the Claude API over plain HTTP has no SDK client on which to install the client-side fallback middleware, a beta feature that retries refusals on other models. An application with its own rules for when and how to retry also falls outside what that middleware is meant for. In both situations the developer writes the refusal retry in the application, and does so with fallback credit.